`ant beta:worker poll` is the host-side process in the Docker self-hosted sandbox demos (`docker/` and `docker-memory/`) of anthropics/claude-quickstarts. In these demos a self-hosted Managed Agents environment acts as a work queue, and the host polls it using the environment key:

```
ant beta:worker poll --on-work on-work.sh
```

For each session the poller claims from the queue, the script `on-work.sh` starts one short-lived Docker container.